**`resumption` (Claude API, beta)**

`resumption` is an optional beta request parameter, available in the `params` of Message Batch requests.

```json
{"resumption": {"type": "enabled"}}
```

With this setting, a response that stops at `max_tokens`, the server timeout, `pause_turn` or a refusal omits any incomplete block from `content`, and `stop_details.resumption` says whether a token continues the turn. A token returned after a refusal is for another model. The default value, `{"type": "disabled"}`, returns no token.